Garden-design questions range from "does basil like sun?" to a full planting plan for a sloped, shaded yard. One landscaping app, built on Claude Opus 5.6, sorts them with a hand-written keyword filter and swaps prompts to get more or less reasoning. The filter keeps misjudging.

Adaptive thinking deserves a look before the filter gets another patch. It is a Claude API thinking feature that is used together with effort levels, the settings of the effort parameter that trade cost against quality. The page at `https://platform.claude.com/docs/en/build-with-claude/adaptive-thinking.md` covers how to set adaptive thinking up, lists the effort levels, and includes usage examples for Claude Opus 5.6, the model this app already runs.

```bash
curl https://platform.claude.com/docs/en/build-with-claude/adaptive-thinking.md
```

The developer can start from those Claude Opus 5.6 examples and pick an effort level from the documented list.